Unattended automation, such as a CI pipeline that manages service accounts or federation rules in a Claude Platform organization, needs an access token with the `org:admin` scope, because those Admin API endpoints accept no other credential. The `ant auth login` command obtains one interactively, which suits a person at a terminal. For pipelines and other non-interactive workloads, mint the token through Workload Identity Federation (WIF) instead.